**Valid values for `crossSessionInbound` in Claude Code**

The Claude Code setting `crossSessionInbound` takes `"accept"`, `"hold"`, or `"refuse"`. In a user, project, local, or `--settings` file, any other value is ignored, and v2.1.248 and later print a warning:

```text
"crossSessionInbound" must be one of "accept", "hold", "refuse"; received "reject". This value was ignored. While it is present, cross-session messages can be held for your approval. Set it to one of the values above.
```

Set the key to a valid value or remove it. Managed settings differ: there an unrecognized value is treated as `refuse`.